**Anthropic Java SDK 2.13.0**

Anthropic Java SDK 2.13.0 was released on 2026-02-05. Its API update added Claude Opus 4.6 and adaptive thinking, among other features. The version also introduced a warning for thinking-enabled usage on the new model. It came one week after 2.12.0 (2026-01-29), the release that had added support for Claude Opus 4.5.